Stray `<thinking>` tags, other internal XML tags, or a tool call spelled out in the response text are symptoms that can appear when Claude Opus 5 runs on the Claude API with thinking turned off. If an application sees these, the suggested change is to stop disabling thinking. Use adaptive thinking, requested with `thinking: {"type": "adaptive"}` or by omitting `thinking`, and bring the effort level down through `output_config.effort` instead of sending `{"type": "disabled"}`.